**Looking for an off switch after a trial**

A small company that sells scheduling software to dental clinics spent a month piping its team's Claude activity records into an internal dashboard. The trial is over, and the developer has been searching for an endpoint or a separate form that stops the recording.

The control is the one the company already used. An admin turns off the Compliance API with the same **Compliance API** toggle that enabled it during setup.

Before flipping it, the team should decide whether it might want this period's data later. Activity and transcripts that aren't captured while the Compliance API is off can't be recovered, even after someone turns it back on.

One exception applies: a Claude Console organization with Enterprise Frontier Safeguards can't turn the Compliance API off itself. An organization that can't do so should ask its Anthropic account team or Anthropic support.